**Q: If I put the Linear Managed Agents bridge on a public tunnel, what stops some stranger's Linear workspace from installing it and running Claude on my account?**

The Linear × Claude Managed Agents quickstart in anthropics/claude-quickstarts handles this with a first-install rule. Its `/oauth/authorize` route has no login in front of it, and every mention from an installed workspace runs a session on your Anthropic credentials. For that reason, the first Linear workspace to install owns the bridge, and installs from any other workspace are refused and revoked. By default, then, ownership depends on who installs first. To pin the choice yourself, set `LINEAR_ALLOWED_ORG_IDS` in `.env`.